**Input fields for `memory_20250818` commands**

Each command of the Claude API's `memory_20250818` tool arrives with its own input fields, next to the `command` field that names the operation. A client-side handler reads them as follows:

| Command | Fields |
|---|---|
| `view` | `path` |
| `create` | `path`, `file_text` |
| `str_replace` | `path`, `old_str`, `new_str` |
| `insert` | `path`, `insert_line`, `insert_text` |
| `delete` | `path` |
| `rename` | `old_path`, `new_path` |

In Python, for example, the `create` branch of the Claude Cookbook's handler passes both of its fields along:

```python
return self._create(tool_input["path"], tool_input["file_text"])
```